Every week, an analyst at a regional furniture retailer loses two working days to pulling numbers together for the marketing team's update. He asks whether anyone has cut down a job of this kind, and by how much.

One reported case comes from Anthropic's own marketing team. According to Anthropic's on-demand webinar "Claude for Marketing Ops and Analytics", the team's weekly metrics report used to take two days and now takes two hours to put together. Ian Chan and Annabel Custer, both members of that team, walk through how they rebuilt it with Claude Cowork. The figure is Anthropic's account of its own report. The analyst can watch the webinar to learn how to build that workflow, since the weekly report is one of the two workflows it teaches.